# Review: proposed IAM grants for a Claude Tag Google Cloud identity

A teammate has drafted roles for Claude Tag's Google Cloud identity connection, in which Claude authenticates through a workload identity pool named `claude`. Claude needs to call models. The draft reads:

```text
member: principalSet://…/workloadIdentityPools/claude/*
roles:  Editor
        roles/iam.serviceAccountUser
        roles/aiplatform.user
```

**The member is too broad.** A member ending in `/*` is the pool-wide principal set, and it should receive no grants at all. Give Claude only what it needs, through an agent's `principal://` member or the organization's `attribute.org` principal set.

**Every role breaks one rule.** Whether Claude acts as the federated identity or as a service account, neither may hold a permission that lets Claude run its own code as a service account, on a virtual machine for instance. Such code could obtain a Google credential that keeps working outside Claude.

- `roles/iam.serviceAccountUser` (**Service Account User**) carries `iam.serviceAccounts.actAs`, which lets Claude attach a service account to a workload it can create. Remove it. Even the form with a service account runs without this permission.
- `roles/aiplatform.user` (**Agent Platform User**) carries `aiplatform.customJobs.create`, along with other permissions that run code. Custom training jobs work without `iam.serviceAccounts.actAs`, so dropping the previous role does not close this path.
- **Editor** is one of Google Cloud's basic roles. Like **Owner**, **Admin** and **Writer**, it contains both permissions above, so none of the four belongs here.

**Requested change.** Replace all three roles with a custom role containing `aiplatform.endpoints.predict`, which is what model calls require, and move the grant off the pool-wide set.